**Our Microsoft Advertising conversion numbers look off. Am I right that the PaidSync.ai plugin can check both the tracking tag and how each goal is set up?**

Yes, both are covered by the `microsoft-uet-conversion-check` skill in the Microsoft Ads Skills by PaidSync.ai plugin. At the tag level, it checks whether the UET tag, which Microsoft Advertising conversion tracking uses, is installed and whether it is recording. At the goal level, it goes through each conversion goal and looks at its type, its tracking status, its count type, its window and its revenue setting. This skill is focused on conversion tracking; for a review of the whole account, the same plugin has `microsoft-ads-audit`, which starts with conversion tracking and continues to structure, bids and budgets.